Kofi, a device administrator, has a working settings endpoint and an identity provider registration. He was about to hand-write the device profile that points laptops at it.

Claude Desktop can build it. On an admin workstation, he opens the configuration window and fills in the **Bootstrap config URL** card in the **Source** section, which points the app at the bootstrap server that returns each user's configuration. For PKCE mode with Microsoft Entra ID, he enters:

- Bootstrap config URL: `https://YOUR_BOOTSTRAP_HOST/user/bootstrap`
- Client ID: `YOUR_CLIENT_ID`
- Issuer URL: `https://login.microsoftonline.com/YOUR_TENANT_ID/v2.0`
- Scopes: `openid offline_access YOUR_CLIENT_ID/.default`
- Redirect port: left empty

The last four fields sit under Bootstrap OIDC parameters. The Redirect port stays empty for Entra and is set for Okta. He then clicks **Sign in** to test and **Export** for his MDM's format.